The roadmap-update skill in Anthropic's product-management plugin addresses the people who lose out when a roadmap is changed. Its last step for communicating a change is to acknowledge impact, asking who is affected and how, and it adds: "Stakeholders who were expecting deprioritized items need to hear it directly."